**Running an MCP task in the background**

Sessions on Bedrock, Vertex or Foundry do not get MCP task support, but other sessions of the Claude Agent SDK for TypeScript gained it in version 0.3.319. To have an MCP (Model Context Protocol) task run in the background, combine streaming input with `CLAUDE_AUTO_BACKGROUND_TASKS=1`. A task that runs this way can be recognized by its `task_type`, which is `"mcp_task"`.